When exactly should the switch be flipped? A developer behind a language-tutoring app on Claude Opus 4.6 has decided to undo a recent change and give Claude its fixed reasoning allowance again, but hundreds of learners are mid-lesson at any moment.

This is a rollback from adaptive thinking (`thinking.type` `"adaptive"`) to extended thinking (`thinking.type` `"enabled"` with `budget_tokens`). On Claude Opus 4.6 and Claude Sonnet 4.6, the budget is restored between turns, so each lesson should pick up the old setting once one turn has finished and before the next begins. The request that follows misses the prompt cache, because thinking settings are part of the cached prompt, and the developer should expect that miss.

The rollback has limits. Extended thinking works but is deprecated on these two models, and Claude 4.7 and later models can't roll back at all, because they return a 400 error for `"enabled"`.